**The `type` field of `multiagent` on a retrieved agent**

The `type` field of an agent's `multiagent` block (`Multiagent` in C# and Go) tells you how much to send when changing the advisor's model in Claude Managed Agents (beta). The advisor is a second model that the agent consults. Retrieve the agent and read the type first. For `multiagent_20261001`, send only `type` and `advisor`, and the agent keeps the block's remaining settings. That shortcut doesn't extend to the `coordinator` type, where each omitted setting takes its default.